Making investment recommendations, executing transactions, binding risk, posting to a ledger and approving onboarding are five things that the Claude for Financial Services agents do not do, according to Anthropic's README. Their job is to draft models, memos, research notes and reconciliations, which a qualified professional reviews; "every output is staged for human sign-off." Verifying those outputs and complying with the laws and regulations that apply to the firm remain the user's responsibility. The same notice in the `anthropics/financial-services` repository disclaims investment, legal, tax and accounting advice.